# Decision Guide: Standalone Setup or Plugin in Claude Code?

Skills, agents, hooks, and MCP servers do not need a plugin in order to work in Claude Code. Each of them runs standalone from your project or your home directory. A plugin is the packaged alternative: a directory holding those components together with a naming file, the `plugin.json` manifest, which Claude Code loads as a single unit. Match your situation to one of the cases below.

**The setup serves one project, or only you.** Leave it standalone.

**Other people should get the same setup.** Make a plugin and share it.

**You want the same components in several projects.** Make a plugin and install it in each project.

**You intend to publish versioned releases.** Make a plugin. It can also be published to a marketplace.

**Your users work on claude.ai or in Cowork.** The plugin folder you build for Claude Code installs in those products too. Plan around one condition: the subset of components available there is different.

**You want to try a plugin without installing it.** Pass its path at startup. The plugin is loaded for that session alone, and sessions started without the flag do not have it:

```bash
claude --plugin-dir ./my-first-plugin
```

**The plugin is a larger one and you want help building it.** Install Anthropic's `plugin-dev` plugin from the `claude-plugins-official` marketplace. It brings skills and agents for writing components (skills, hooks, and MCP servers, for instance) and for validating the result. Once it is installed, type `/plugin-dev:create-plugin` followed by a description of what you want, and Claude takes you through design, creation, and validation.